**Regulatory civil investigative demand (CID)**

A civil investigative demand, or CID, is the regulatory category among the five subpoena types in the `subpoena-triage` skill, which ships in the litigation-legal plugin of Anthropic's claude-for-legal repository. The skill names the FTC, SEC, DOJ and a state attorney general as issuing bodies. It describes CIDs as having different rules and a different posture from civil subpoenas, calling them "often more deferential but also more consequential."